# Worked example: planning Claude cloud links for Google Cloud and Azure

A company's security team has been approved for Anthropic's Cyber Verification Program. The team uses Claude for its own work in two places:

- One Google Cloud project, where it runs both Claude Models on Google Cloud (Google managed) and Claude Models on Google Cloud (Anthropic managed)
- One Azure subscription, where it uses Claude in Microsoft Foundry

The question is how many linked cloud accounts it needs. A linked cloud account is an account that the organization has proved it administers, so its programs can apply there.

**Google Cloud.** Two platforms are in use, yet both are already set up in the same project. A Google Cloud project link spans the Anthropic managed and Google managed offerings in that project, so one link is enough.

**Azure.** A linked Azure subscription covers exactly one platform, Claude in Microsoft Foundry. The users are the company's own team, not customers of its product, so the company links the subscription itself.

The total is two links for three platforms.

For each link, the team goes through three stages. It identifies the account by entering its ID in the Verification Portal, where organizations request Anthropic's programs. It grants verification access, with an admin of the account running a short setup in the cloud. Then it verifies, and the portal checks the result.

Afterward, the team turns on the program's access levels for the Google Cloud project under **Access on linked accounts**. It also consults the Claude Help Center list of platforms that offer the program, because linking doesn't add a program to a platform that lacks it.